**How to classify an airline's Claude-powered trip search and support assistant**

An airline building on Claude Platform may offer several features that accept free text. Each is classified as promptable or non-promptable by what end customers (here, travelers) can do and what they get back. These steps cover the two common features.

1. **Check what trip search returns.** A traveler might type "a long weekend somewhere warm in March". If the feature responds only with hotels or flights from your inventory, it matches the typical travel search offering, which is non-promptable because of limited output. The traveler's own wording does not change that.

2. **List the sources behind the support assistant.** For the non-promptable classification, answers are drawn only from your flight data, your policies, and the customer's bookings.

3. **Confirm when answers are checked.** In the typical non-promptable airline support assistant, each answer is checked against those sources before it is displayed.

4. **Test a request outside those sources.** Ask for something unrelated to flights, policies, or bookings. The non-promptable version declines it. With steps 2 through 4 satisfied, the assistant is non-promptable because of limited output, although travelers ask questions in their own words.

5. **Compare it with a general-purpose assistant.** If travelers can ask anything and receive Claude's answers as written, the feature fits the general-purpose assistant, a promptable offering. That category includes assistants built for one profession, so a tool aimed at travel agents that answers any question with Claude's text as written is promptable as well.